**Q: I'm new to this. When the Claude Cookbook talks about "content moderation", does it just mean deleting bad comments?**

It is broader, and it happens earlier. In the Claude Cookbook guide "Content policy enforcement with Claude", moderation means comparing content with a written policy before the content goes out, then choosing one of three outcomes: publish it, reject it, or route it to a human reviewer. User comments count, and so do seller listings, ad creatives and marketing campaigns. A policy, legal or brand team writes the policy in plain English, and content arrives faster than reviewers can read it. That creates the central difficulty: people write policy as prose, while enforcement has to be consistent, cheap and auditable.